A chess-coaching app runs on `claude-sonnet-4-6` and is about to switch to `claude-sonnet-5-6`. Its developer maintains a tool that pulls in the cases Anthropic sends for review and wants to check that both models are covered.

The tool uses the Safety Cases API, a beta part of the Compliance API for listing, reading, and responding to Safety Cases. Both IDs are among its supported models:

- **Fable:** `claude-fable-5-2`, `claude-fable-5-1`, `claude-fable-5`
- **Mythos:** `claude-mythos-5-2`, `claude-mythos-5-1`, `claude-mythos-5`, `claude-mythos-preview`
- **Opus:** `claude-opus-5-6`, `claude-opus-5-5`, `claude-opus-5`, `claude-opus-4-8`, `claude-opus-4-7`, `claude-opus-4-6`, `claude-opus-4-5-20251101`
- **Sonnet:** `claude-sonnet-5-6`, `claude-sonnet-5-5`, `claude-sonnet-5`, `claude-sonnet-4-6`
- **Haiku:** `claude-haiku-5-5`, `claude-haiku-4-5-20251001`

That makes 20 models. When comparing against a configuration file, note that two of the IDs carry a date suffix: `claude-opus-4-5-20251101` and `claude-haiku-4-5-20251001`.